Priyanka leads support at a software company and is wary of a proposal to trim her ticket agent's history mid-run. She fears it will forget which tickets are finished or where they were sent.

The proposal is SDK-based automatic context compaction: the `compaction_control` parameter in the Anthropic Python SDK (0.74.1 or later), which replaces the conversation with a summary after a token threshold is passed. The Claude Cookbook demo of November 24, 2025 speaks to her concern. Its summaries retained the ticket IDs, the categories and priorities assigned, the teams each ticket was routed to, and overall progress. One summary, for example, listed TICKET-2 as billing, high priority, billing-team, resolved. All five tickets were still properly classified, prioritized, routed and answered.

That was one demo run. For Opus 4.6, server-side compaction is the recommended option.